**Q: Did Claude save Lyft money, and where did it go?**

Lyft says it saved millions of dollars and put the funds back into its support agents. Elyse Hovanesian, Lyft's Product Lead for AI in Support, stated it this way in Anthropic's case study: "Through using Claude, we've saved millions, which we have reinvested in upskilling our customer support agents." She added, "We've empowered our agents to focus on those more complex issues that really require human care." Lyft also reinvested savings in programs such as Lyft Silver, its service that gives older riders dedicated one-on-one support.